"What is the Claude Platform?" is the title of the opening part of Claude Platform 101, a course on Claude Academy. Three lessons make up this part. The first shares the part's title, "What is the Claude Platform?". The second is "Your first API call", and the third is "Choosing the right model".